The Model Context Protocol, abbreviated MCP, is an open protocol that enables integration between LLM applications and external data sources and tools. An application built on a large language model uses MCP to work with data and tools that sit outside it. Claude Desktop supports local MCP servers, which are MCP servers installed on the user's own computer, and it offers desktop extensions as the easier way to install and manage them.